**Q: My timekeeping tool isn't one that payroll-prep names. Would Claude write code against that tool's API to pull it in?**

No, hand-building against a raw API is ruled out. The payroll-prep skill in Anthropic's small-business plugin describes its named connectors as "the tested paths, not a wall." If the owner wants the flow to use a tool that isn't connected or listed, the skill tells Claude to offer `build-connector`. That option checks the connector directory first and otherwise connects through Zapier. Once the connection exists, the tool joins payroll-prep like any other optional connector, and it works under the same approval gates, so nothing stages until the owner explicitly approves the run.